Kenji tests builds for a small studio whose Unity fitness app runs live coaching sessions over the Zoom Video SDK. On his own well-used test phone everything works, yet a colleague who installed the newest build reports that the coach can neither see nor hear her. The Zoom plugin's "Unity Common Issues" guide, in Anthropic's knowledge-work-plugins repository, treats trouble of this kind under "Platform build permission problems."

Two steps are given. One is to confirm microphone and camera permissions in the build settings for the target platform, the platform that the build is made for. The other is to re-test on clean devices with fresh permission prompts. Kenji's phone answered those prompts long ago, so he checks both permissions in the build settings, then installs the app on a clean device and watches how it behaves when the prompts appear for the first time.